`promptfooconfig_retrieval.yaml` is the config that Promptfoo receives when the retrieval system is evaluated in isolation in the Retrieval Augmented Generation (RAG) cookbook of Anthropic's claude-cookbooks repository. The working directory for the command is `evaluation`. The config follows `-c`, and the output path `../data/retrieval_results.json` follows `--output`:

```
npx promptfoo@latest eval -c promptfooconfig_retrieval.yaml --output ../data/retrieval_results.json
```